A clinic operations manager drafted a spec for a new coordinator, and the recruiter sent it back. It read as though it came from the job title alone, and requirements like "strong communicator" gave interviewers nothing to check.

Two phrases in a Claude Cowork prompt address this. The first is "walk me through the intake," which asks Cowork to interview her before drafting anything. That makes the conversation the deliverable, so the role spec is built from her answers and isn't guessed from a title. The second is "push back where I'm vague." It gives Cowork permission to act as a good recruiter would and notice when "strong communicator" has to become a testable signal. She puts both in her request, then asks Cowork to write the spec in her company's standard format once the interview is done.